**I only checked file metadata for sensitivity labels. Am I missing other spots?**

Yes, two of them. Claude's Compliance API can surface the Microsoft Purview sensitivity labels (MIP labels) that a file had at upload in three places:

1. Get file metadata, for files in chats.
2. Get chat messages, inside the `files` entries on each message.
3. The Activity Feed, on the `claude_file_uploaded`, `claude_project_file_uploaded`, and `claude_project_document_uploaded` activities.

In all three, look for the `purview_sensitivity_labels` field. The Activity Feed matters most for project files, because file metadata and chat messages always leave the field absent or `null` for those. Labels are a beta feature for Claude Enterprise organizations, and some organizations, such as those with zero data retention, don't receive them.